Dmitri, counsel at an event-ticketing firm, is reading a supplier's draft that has sections on handling data, keeping secrets and the promises each party makes. He wants to know what a structured review looks at in each.

The review-contract skill in the Legal Productivity Plugin, hosted in Anthropic's anthropics/knowledge-work-plugins repository, lists key review points for all three. Under data protection, they are the DPA requirement (whether a data processing agreement is called for), processing terms, sub-processors, breach notification and cross-border transfers. Under confidentiality, they are scope, term, carveouts and return/destruction obligations. Under representations and warranties, they are scope, disclaimers and survival period. Each clause is assessed against the organization's playbook of standard positions, or generic standards, and noted as present, absent or unusual.